Stale tool output in a long Claude API conversation can be dropped with a beta context edit. From Go, the request opts in with `anthropic.AnthropicBetaContextManagement2025_06_27`, not the compaction beta, and is sent through `client.Beta.Messages.New`. The Anthropic Go SDK struct that does the job is `anthropic.BetaClearToolUses20250919EditParam`, shown here with illustrative numbers for `Trigger`, `Keep` and `ClearAtLeast`.

```go
Betas: []anthropic.AnthropicBeta{anthropic.AnthropicBetaContextManagement2025_06_27},
ContextManagement: anthropic.BetaContextManagementConfigParam{
    Edits: []anthropic.BetaContextManagementConfigEditUnionParam{
        {OfClearToolUses20250919: &anthropic.BetaClearToolUses20250919EditParam{
            Trigger:      anthropic.BetaClearToolUses20250919EditTriggerUnionParam{OfInputTokens: &anthropic.BetaInputTokensTriggerParam{Value: 30000}},
            Keep:         anthropic.BetaToolUsesKeepParam{Value: 3},
            ClearAtLeast: anthropic.BetaInputTokensClearAtLeastParam{Value: 5000},
        }},
    },
},
```